**Why a user on a custom role can't create a skill in Claude**

Two conditions must both hold for a Claude Enterprise user on a custom role to create or upload a skill. The role must include the "Create skills" capability, and the organization-level switch must be on. No role overrides that switch when it is off, though Owners keep the ability to provision skills for the organization. The switch is named "User-created skills".